Two teams at an engineering firm are testing Claude prompts. One wants senior staff to read every routine ID extraction. The other is testing drafts on a specialized, high-stakes structural question and wonders whether people need to look at them at all.

Both have human grading the wrong way round. In an eval, a test that models take, human grading means that a person reads each answer. Claude Academy's Introduction to Evals course says this gives the best quality but is slow and costly, so it comes last, after code-based grading and an LLM judge (a second model that checks answers). The first team should let code check the IDs. The second should keep its reviewers, because people remain the right graders for specialized, high-stakes work and for answers that come down to judgment.